The operations manager at a bus ticketing company faces two recurring questions. Passengers ask where the money for their cancelled trips is, and the finance lead asks which payments have settled. He would like Claude to help with both from the company's Paytm account.

Paytm Payment Gateway, a Claude marketplace listing that links a Paytm merchant account to Claude, has a pair of tools for each topic. The refund tools are `fetch_refund_status` and `fetch_refunds`. The settlement tools are `fetch_settlement_orders` and `fetch_settlements_by_date`.

According to the listing, a connected user can track refunds and review settlement status through conversation, without switching dashboards or making API calls. The passengers' questions fall under the refund pair, and the finance lead's questions fall under the settlement pair. Together the four make up a third of the 12 tools in Paytm Payment Gateway.